**Who enables customer-managed keys for an organization?**

*I administer our Claude Platform organization and expected to flip a switch myself so we could bring our own encryption keys. Which toggle enables the feature?*

Enabling it goes through Anthropic. Customer-managed encryption keys (CMEK) are turned on for an organization by its Anthropic account team, so the step to take is asking your account team to turn CMEK on. One visible sign that it may be off is a missing **Encryption keys** section on the Data retention page of the Claude Console, even after you select **Organization** from the dropdown menu at the top. That symptom can also mean your role doesn't include the section, so consider both causes.